"Every person, every day, powered by AI" was set as the standard, and leaders showed staff useful AI applications themselves. Guidelines were written to enable AI use rather than restrict it. A capability program mixed hands-on practice with educational programs and tutorials, and business units were encouraged to develop their own AI applications for core workflows. These four elements (vision, guardrails, skills development and use case development) made up the strategy that the analytics consultancy Quantium followed in implementing Claude, according to Anthropic's case study.